**Our team has services in Java, PHP, C# and Go. What is the setting that controls tool selection called in each Claude SDK?**

The Claude API parameter is `tool_choice`, which is also the keyword you pass in Python. Your four SDKs spell it differently:

| SDK | Name |
| --- | --- |
| Java | `toolChoice` |
| PHP | `toolChoice` |
| C# | `ToolChoice` |
| Go | `ToolChoice` |

Java and PHP begin it with a lowercase letter, while C# and Go capitalize it. It is the same parameter under each name, with four options: `auto`, `any`, `tool` and `none`. The `any` and `tool` types force a tool call, and some models, including Claude Opus 5.6 and Claude Sonnet 5.6, return a 400 error for them.